**Does `subagent_type` in Claude Code's Agent tool have to match the agent name character for character? I assumed "Code Reviewer" would miss an agent called `code-reviewer`.**

It would match on version 2.1.140 or later. That Claude Code release, from May 12, 2026, improved how the Agent tool matches its `subagent_type` value, making it insensitive to both case and separators. Your example is the very one given for the change: `"Code Reviewer"` resolves to `code-reviewer`. The capital letters don't matter, and neither does the space in place of the hyphen. The leniency described covers those two kinds of difference, case and separators.